A newsletter editor at a trade association has described her clipped summary style to an AI model in several ways, and the results still vary from issue to issue. Anthropic's article "Best practices for prompt engineering for 2026" suggests showing the style through an example, a method known as one-shot prompting (one example) or few-shot prompting (several).

The article says examples aren't always necessary. They help when the format is easier to show than describe, when a specific tone or style is needed, when the task involves subtle patterns or conventions, or when simple instructions haven't produced consistent results. Its sample prompt opens with "Here's an example of the summary style I want:", gives an article with its summary, and then asks for the new article in the same style. The advice is to start with one example and add more only if the output still doesn't match.